A developer tools company has a Claude-based assistant that answers questions about its API from retrieved context. The grading prompt says "rate helpfulness 1-5", and nobody on the team can say what separates a 3 from a 4.

The trouble lies in the rubric, the criteria that a judge model reads when grading an eval's outputs. A rubric should consist of concrete, checkable claims in place of vague scales. Two that fit this product are:

- "the response cites at least one source from the context"
- "the response does not fabricate API parameters"

Each can be confirmed or rejected by reading the answer. The same advice holds whether the rubric is used pointwise, to score a single output, or handed to a pairwise judge that picks the better of two outputs.